**Troubleshooting: code execution output or files seem to be missing (Anthropic Go SDK)**

*Symptom.* A Go program sends `CodeExecutionTool20260521Param`, the non-beta server-executed code execution tool, on `client.Messages.New`. It prints no output, or collects no generated files.

*Check 1: the union type.* This tool returns a `BashCodeExecutionToolResultBlock`, whose `b.Content` can hold a result or an error. Read `b.Content.Type` first. With `"bash_code_execution_result"` you get `Stdout` and `ReturnCode`; otherwise look at `ErrorCode`.

*Check 2: a second block type.* Another tool in the request may list code execution in its `AllowedCallers`, and `web_search_20260209` and later versions do so by default. In that case the output can come back as a `CodeExecutionToolResultBlock`, which a switch with only the bash case skips. This block has the same `Content.Stderr` and `Content.ReturnCode`.

*Check 3: encryption.* A `CodeExecutionToolResultBlock` offers `Content.Stdout` unless the result is encrypted. The type `"encrypted_code_execution_result"` has no readable stdout.

*Check 4: file location.* Files Claude wrote appear one level deeper, in `b.Content.Content`, with one `FileID` per entry.

```go
var fileIDs []string
for _, block := range response.Content {
    switch b := block.AsAny().(type) {
    case anthropic.BashCodeExecutionToolResultBlock:
        if b.Content.Type == "bash_code_execution_result" {
            fmt.Println(b.Content.Stdout, b.Content.ReturnCode)
            for _, output := range b.Content.Content {
                fileIDs = append(fileIDs, output.FileID)
            }
        } else {
            fmt.Println("error:", b.Content.ErrorCode)
        }
    case anthropic.CodeExecutionToolResultBlock:
        switch b.Content.Type {
        case "code_execution_result":
            fmt.Println(b.Content.Stdout, b.Content.ReturnCode)
        case "encrypted_code_execution_result":
            fmt.Println(b.Content.ReturnCode, b.Content.Stderr)
        default:
            fmt.Println("error:", b.Content.ErrorCode)
        }
        for _, output := range b.Content.Content {
            fileIDs = append(fileIDs, output.FileID)
        }
    }
}
```